**Q: We already use Kira. I assume the claude-for-legal corporate-legal plugin wants bulk review sent there first, with tabular-review only cleaning up afterwards?**

The advised order is the reverse. The `tabular-review` skill describes itself as "the in-house option for anything it can handle" and its advice is to "run it first, hand off the residue." The residue, meaning the review left over, goes to Luminance or Kira through the plugin's `ai-tool-handoff` skill. That handoff skill is meant for cases where the corpus is too large or the team prefers a dedicated platform, so a team's preference for Kira is a recognized reason to hand work over. The sequence that `tabular-review` recommends still begins with its own grid, one row per document and one column per data point.